**How do I see which event types my MCP server offers? One of mine seems to have been dropped and I can't tell why.**

Look at **Event types** in the Events tab of the MCP Inspector web client. It shows the result of `events/list`, with each type's description and the delivery modes it supports.

The same view also helps with the dropped type. Types that are excluded for invalid `x-mcp-header` annotations are still listed, together with the reason, so check there for your missing type and read why it was excluded. The Events tab is available only on a modern-era connection to a server that declares the Events extension (`io.modelcontextprotocol/events`); it does not appear on a legacy connection.